**How do I remove a watched registry from Legal Builder Hub?**

Through `/legal-builder-hub:customize`, expect an offer to pause it rather than delete it. The `customize` skill in Anthropic's Legal Builder Hub plugin has a guardrail telling Claude never to delete a section of the profile. When you ask to "remove" a watched registry, meaning one of the GitHub repositories or URLs the hub pulls community skills from, the skill has Claude offer to mark it `[Paused]` and explain the consequence. A paused registry keeps its install history, but the hub stops running update checks against it.